The admin panel of a chess coaching platform shows which kind of secret its Java server uses to reach Claude. Its helper treats some backend classes with null checks and others with `isPresent()`, and the developer would like a single style.

Version 3 of the Anthropic Java SDK, which uses API version `2026-10-21`, brings these credential getters into line. `apiKey()` and `authToken()` on `AnthropicBackend` now return `Optional<String>`. In v2 each returned a `String` that was `null` when the backend had no credential of that kind. On `BedrockBackend`, `apiKey()` and `awsCredentialsProvider()` also return an `Optional` in v3. `apiKey()` on `AwsBackend` and `BedrockMantleBackend` already did, so code for those two stays as it is.

```java
// v2, AnthropicBackend
String apiKey = backend.apiKey();
if (apiKey != null) {}

// v3
Optional<String> apiKey = backend.apiKey();
if (apiKey.isPresent()) {}
```